**Can an organization's settings stop Claude batch submissions?**

*I'd assumed that features outside ZDR always keep working and simply follow their own retention. Is the Batch API an exception?*

For some organizations, yes. The Claude Batch API (`/v1/messages/batches`) refuses new batches for some organizations that are under Enterprise Frontier Safeguards zero data retention (EFS ZDR, in beta) or that have Anthropic Human Review turned off. Either condition can apply, and the refusal affects some such organizations rather than all of them.

An accepted batch gains no coverage from being accepted. Batch processing is not eligible for Legacy ZDR, EFS ZDR or HIPAA readiness, because it requires async storage, and its data is retained for 29 days.